**Changing what a Claude apps gateway asks the identity provider for**

By default a Claude apps gateway requests four scopes at sign-in: `openid`, `profile`, `email` and `offline_access`. A provider may refuse one it does not know, or may release groups or email only for a custom scope. In either case, write a new list in `oidc.scopes` in `gateway.yaml`. That list replaces the default entirely, so repeat every scope you still want. `openid` cannot be left off. Without `offline_access` there are no refresh tokens, which sends developers back through browser login each time `session.ttl_hours` elapses.